Before a school-bus routing company uploads secrets from its vault, the developer wants oversized ones caught locally, with a message that names the culprit.

The uploads add credentials to a Bundle through the Claude Tag API (beta, limited to Claude Enterprise organizations). That API rejects an oversized secret with `400` and no error code, so a local check gives a clearer message. The limits are in bytes: 8,192 for the `value` of a `bearer` credential's header and for a `basic` credential's `password`, and 65,536 for `key` (`gcp_service_account_key`) and for `private_key` (`oauth2_jwt_bearer`).

```python
MAX_BYTES = {"value": 8192, "password": 8192, "key": 65536, "private_key": 65536}

def fits(field, secret):
    return len(secret.encode()) <= MAX_BYTES[field]
```

This Python check encodes the string first, so it counts bytes. If the API refuses any field of an add request, it stores nothing.